Removing a date from the system prompt stops future breakage, yet rolling the cleaned prompt out to conversations in progress would break them once more: their `thinking` blocks were signed against the old text. Claude API models with preserved thinking, Opus 5.5 for instance, cannot tell a repair from any other change to `system`, `tools` or the opening message. For that reason running conversations generally, with some exceptions, continue with those values as they stood in their last successful request.